**Q: I'm new to Zoom's OAuth setup. What do the permission strings for Zoom Events endpoints look like, and why do I keep seeing each one twice?**

Those strings are granular OAuth scopes. The partner-built Zoom plugin in Anthropic's knowledge-work-plugins GitHub repository maps them to API endpoints in `skills/oauth/references/granular-scopes.md`. Every Zoom Events endpoint in the Files, Hubs, Registrants, Reports, Sessions, Speakers and Ticket Types groups is listed there with two scopes. One is a base scope shaped `zoom_events:<action>:<resource>`, and the other is that same string with `:admin` appended. Getting a session's information, for example, is listed with this pair:

```
zoom_events:read:session
zoom_events:read:session:admin
```

In these groups the action part is `read`, `write`, `update` or `delete`.